**Q: sec-default's held-verdict notice: which kinds can it name?**

When Claude Code's sec-default mod holds a `tool.check` verdict over a plugin you installed, its notice names one of eight kinds: `deny rule`, `ask rule`, `<event> hook's ask`, `<key> setting's ask`, `<plugin>'s ask`, `ask cap`, `permission prompt` and `refusal`. A `permission prompt` is an ask that names nothing, and a `refusal` is a deny that names no rule. Only the two rule kinds, `deny rule` and `ask rule`, include the words `in your settings` and a rule. If the engine ran several plugins as one batch, the notice names them together in the engine's own form, such as `audit+easy`.